**`add_dirs` in the Python Agent SDK**

`add_dirs` lists additional directories that Claude can access. It is a `list[str | Path]` field of `ClaudeAgentOptions` in the Claude Agent SDK for Python, with the default `[]`. The SDK hands every entry to Claude Code as `--add-dir`. As a result, with the `project` setting source, Claude Code also loads the skills, commands and subagents of each listed directory.

```python
from claude_agent_sdk import ClaudeAgentOptions

options = ClaudeAgentOptions(add_dirs=["../shared-lib"])
```